Zero, `null`, and absent mean three different things when parsing Claude Enterprise Analytics API records. Zero counts are what an unused product shows. A `null` field marks an unavailable value, as with `distinct_skills_used_count` in `chat_metrics` once user activity is filtered by project. Absent fields occur for Chat and Cowork unified on deployments that do not offer it. Apart from that exception, per-product metric objects, including those for Cowork and Office Agent, are always included.